Ingrid manages rental properties, and her agent drafts maintenance reports overnight on a schedule. Her developer wrote a script that keeps asking the API whether each job has finished, and she would prefer to be told when something happens.

Claude Managed Agents offers webhooks for this. They are an alternative to polling or streaming for unattended deployments, meaning scheduled agents that run with nobody watching. Webhooks exist for the lifecycle events of seven kinds of resource: sessions, vaults, agents, deployments, deployment runs, environments and memory stores.

For Ingrid's case, the session and deployment-run events are the relevant ones, since each firing of a scheduled deployment is tracked as a deployment run and, on success, produces a session. Her developer will find the documentation at `/managed-agents/webhooks` and can use webhooks in place of the polling script.